What `native-tls` adds to the Anthropic Rust SDK is a different TLS library. TLS is the protocol that encrypts connections, and with this Cargo feature (an optional part of the `anthropic` crate) turned on, the SDK uses the system's TLS library in place of rustls. One command enables it:

```bash
cargo add anthropic --features native-tls
```

The SDK is Anthropic's async Rust client for the Claude API. It is in beta, so minor releases before version 1.0 can include breaking changes.